**Exercise with solution: validate a fallback credit header (TypeScript)**

*Problem.* Fallback credit, in beta on the Messages API, reduces the cost of retrying a refused request on a different model and requires a beta header. Write a plain TypeScript helper that says whether a header is listed for a platform. The string keys are this exercise's own labels.

*Solution.*

```typescript
const TWO = ["fallback-credit-2026-07-01", "fallback-credit-2026-06-01"];
const FOUR = [
  ...TWO,
  "server-side-fallback-2026-07-01",
  "server-side-fallback-2026-06-01",
];

const LISTED: Record<string, string[]> = {
  claudeApi: FOUR,
  claudePlatformOnAws: FOUR,
  googleCloudAnthropicManaged: FOUR,
  microsoftFoundry: FOUR,
  amazonBedrock: TWO,
  amazonBedrockRuntime: TWO,
  googleCloudGoogleManaged: TWO,
};

const isListed = (platform: string, header: string): boolean =>
  (LISTED[platform] ?? []).includes(header);
```

*Why two arrays are enough.* Seven platforms share only two sets of choices: four platforms have four headers, and three have two.

*Cases to trace.*

1. `isListed("claudeApi", "server-side-fallback-2026-07-01")` is `true`. A Claude API request carrying either `server-side-fallback-*` value already meets the requirement, as it does on Claude Platform on AWS, Claude Models on Google Cloud (Anthropic managed) and Microsoft Foundry.
2. The same header with `amazonBedrock` or `amazonBedrockRuntime` gives `false`. Amazon Bedrock and Amazon Bedrock (bedrock-runtime) share the `TWO` set, while Claude Platform on AWS follows the Claude API.
3. `fallback-credit-2026-06-01` gives `true` for every key, because this June header remains an option everywhere.
4. `server-side-fallback-2026-06-01` gives `true` only for the keys mapped to `FOUR`, so Claude Models on Google Cloud (Google managed) returns `false`.

The helper checks headers only. Supported models vary by platform and need their own check.